**Per-entry spend controls in `fallbacks`**

Entries in the `fallbacks` field accept settings that hold down cost in server-side fallback, the Claude API beta that retries a refused request on another model:

- `max_tokens` or `output_config.effort` limits what that fallback model writes.
- `speed` set to `null` runs the attempt at standard speed and standard prices.

The second setting matters because an attempt that runs in fast mode follows fast mode pricing. Each control is set on an individual entry.